`invalid_metadata` is an error code that the Claude platform's beta Environments API returns with HTTP status 400. It covers three kinds of problem in the `metadata` field: too many keys, a key or value that is too long, or use of a reserved key. The error message names each problem it found.

```
error_code: "invalid_metadata"
```